**The filled text on my non-fillable form is in the wrong place. Where do I start debugging, according to the pdf skill's FORMS.md?**

Start from the way the coordinates were produced, because the guide in anthropics/skills gives one check per approach. With Approach A, structure extraction, confirm that you are using PDF coordinates from form_structure.json together with `pdf_width`/`pdf_height`. With Approach B, visual estimation from page images, confirm that the image dimensions match and that the coordinates are accurate pixel values. With the Hybrid Approach, which combines the two, make sure the coordinate conversions are correct for the visually estimated fields, meaning the ones scaled from image coordinates to PDF coordinates.